# Worked example: moving a team's Claude Code customizations under a managed policy

A team keeps two skills and a subagent in its repository's `.claude/` folder and a custom slash command in `.claude/commands/`. The platform team then rolls out Claude Code managed settings, the policy that admins own and engineers cannot turn off, containing these keys:

```json
{
  "disableSideloadFlags": true,
  "strictPluginOnlyCustomization": ["skills", "agents"],
  "strictKnownMarketplaces": [
    { "source": "github", "repo": "example-corp/approved-plugins" }
  ],
  "syncClaudeAiPlugins": false
}
```

Together, `disableSideloadFlags`, `strictPluginOnlyCustomization`, `strictKnownMarketplaces` and `syncClaudeAiPlugins` are the four managed keys that govern the origin of skills, agents and plugins.

**What the team sees.** The checked-in skills and subagent no longer load, which is the effect of `strictPluginOnlyCustomization`. The slash command is gone too, because that key also stops custom slash commands from loading out of `.claude/commands/` or `.claude/skills/`. Copying the command into an engineer's own folder of either name would not bring it back, since those folders are covered just as the repo's are.

**The workaround that fails.** One engineer tries to sideload the subagent with a startup flag for a single run. Claude Code rejects the flag at startup: `disableSideloadFlags` applies to the flags that sideload a plugin, an agent or an MCP config.

**The route that works.** Under this policy, teams share skills and subagents through a plugin in the approved marketplace, here `example-corp/approved-plugins`. The team packages its two skills and its subagent that way.

**What the platform team reviews afterwards.** The rollout began from a sample lockdown file, which is meant as a starting point to be tailored to each environment. Each deny rule in such a file removes some capability, so the team weighs the rules against the data classification of the repo.